Summarized messages are the ones a developer sent to a Claude API on-demand compaction request (beta `compact-2026-09-04`), and removing them is the developer's job. Once the `compaction` block is adopted, none of them belongs in the history. The API may accept a request that repeats them after the block, so the absence of an error proves nothing. Two things go wrong in that case. The model reads the same material twice, first as summary and then verbatim. On a model with preserved thinking, the thinking inside the repeated messages and in the messages after them also becomes invalid.